`UserSearchInput` is the Pydantic input model in the complete example of Anthropic's mcp-builder Python guide (`anthropics/skills`). Its `model_config` strips whitespace from strings and validates on assignment. It has one required field, `query`, and three fields with defaults: `limit`, `offset` and `response_format`.

```python
class UserSearchInput(BaseModel):
    '''Input model for user search operations.'''
    model_config = ConfigDict(
        str_strip_whitespace=True,
        validate_assignment=True
    )

    query: str = Field(..., description="Search string to match against names/emails", min_length=2, max_length=200)
    limit: Optional[int] = Field(default=20, description="Maximum results to return", ge=1, le=100)
    offset: Optional[int] = Field(default=0, description="Number of results to skip for pagination", ge=0)
    response_format: ResponseFormat = Field(default=ResponseFormat.MARKDOWN, description="Output format")
```